**On Argo CD 3.1, I put the chart version in `targetRevision` for the Claude Enterprise MCP tunnel chart, as I do for other charts. Is that pinned?**

It isn't. With a version in `targetRevision`, Argo CD deploys whichever chart the registry serves. On Argo CD 3.1 or later, use the `oci://` source and put the digest of the chart that you verified in that field:

```yaml
source:
  repoURL: oci://us-docker.pkg.dev/anthropic-public-registry/charts/tunnel
  path: .
  targetRevision: <chart-digest>
```

Replace `<chart-digest>` with your verified digest, and keep a digest there. The `path` is a single dot. Argo CD releases before 3.1 need a different source with a `chart` field, which accepts only a version.